Dagster+ MCP is a plugin listed in the Claude marketplace, at claude.com/marketplace/plugins/dagster-mcp. Its listing describes it in one line: "Investigate issues and take action in your Dagster+ deployment from Claude." The plugin therefore covers two kinds of work, looking into problems in a Dagster+ deployment and acting on that deployment, and both happen from within Claude. The listing names 24 tools and offers an "Add to Claude" link.